**Q: A skill I never added showed up in my Claude Skills list with a little team marker next to it. Where did it come from, and am I stuck with it?**

That is a provisioned skill. Owners of Claude Team and Enterprise organizations can provision skills (packages of specialized knowledge and workflows for Claude) for all users, and those appear in each member's Skills list with a team indicator. You can toggle it on or off according to your preference.

Provisioned skills aren't your only option, either. Once skills are enabled at the organization level, you can also toggle on example skills and upload personal skills of your own from your skills list.